The beta feature known as WAG, short for workload authorization grants, belongs to agent identity in self-hosted Claude Managed Agents. It lets your server obtain an OAuth access token for each agent, so that agents can call MCP servers that an authorization server protects. The token obtained this way takes the place of one that you would otherwise supply yourself.